**Q: Do I have to upload every file to Cowork and then download the results back into my folders?**

Not on desktop. There, Claude Cowork has direct local file access: Claude can read from your local files and write to them, with no manual uploads or downloads. If you ask it to organize files that sit on your computer, for example, it can work with those files directly.

Cowork sessions run in the cloud, so Claude reaches your files through the Claude Desktop app on that computer. Local file access requires the Claude Desktop app for macOS or Windows to be open and connected. You also need a paid Claude plan (Pro, Max, Ultra, Team or Enterprise) to use Cowork.